**Q: I run with `prefix_mismatch_behavior` at `"error"`. Will compaction by itself make my next Claude request fail?**

It caused no failure in Anthropic's November 9, 2026 Messages API test on Claude Opus 5.5 and Claude Fable 5.2, which used adaptive thinking, `high` effort, no caching, and one counted compacted conversation per model. Compaction summarizes the context once it passes a token threshold, here 50,000 tokens. A first request of about 55,700 tokens passed that trigger, and the reply held a compaction block followed by a thinking block. The next request sent the reply back unchanged, added one new user turn, and succeeded. The 400 errors appeared when that request also added a tool to `tools` or reworded the system prompt.